**Teable's Claude plugin shows a "Verified" label. Does that mean Anthropic confirmed who the developer is?**

Yes, that reading is correct. Verified is the developer tier shown on the Teable plugin's page in the Claude marketplace, and verified plugins come from developers whose identity Anthropic has verified. The developer in this case is Teable itself, which the page names as the maker. The label is defined in terms of the developer's identity. As for where the plugin is filed, it appears under two marketplace categories: Code and Databases.